Diego runs long refactoring jobs in Claude Code's auto mode. Now and then a tool call he considers harmless is denied, and he types "go ahead, try that again" himself. He would like a script to give that signal.

`PermissionDenied` is the hook event for auto-mode denials; a hook is a handler that Claude Code runs automatically when its event fires. The hook can return `retry: true` inside `hookSpecificOutput`, which tells the model that it may retry the denied tool call:

```json
{
  "hookSpecificOutput": {
    "hookEventName": "PermissionDenied",
    "retry": true
  }
}
```

The field signals that a retry is permitted. It doesn't work in every case: Claude Code ignores `retry` for no-verdict denials, so Diego's script can't count on it for those.